A hotel group's sync script sends the label category `Property`, while the category set up in claude.ai is `property`. The same script reads hotel names such as "Côte Sauvage" from two exports that look identical on screen but encode the accented letter differently.

Both problems trace to how the Claude Admin API compares project tags (beta, header `ce-project-tags-2026-10-09`). Each name in `tags` must match a tag key's `key` exactly, including case, so `Property` does not match `property`. Values are compared the same way, and the same text in two Unicode forms counts as two values.

The fix has two parts. The script takes each name from the `key` of the tag keys that `GET /project_tag_keys` lists, under `https://api.anthropic.com/v1/organizations/apps`. It also converts hotel names to one Unicode form and one capitalization before sending them, matching the values already in use.